# Claude Code hooks: choosing a fix from what you see

Hooks are commands that Claude Code runs automatically on lifecycle events. Their problems surface either in the `/hooks` menu or in the transcript, and the wording usually points to the next move.

**The menu says `Only hooks from managed settings run here`.** Your organization has set `allowManagedHooksOnly`. Hooks in user, project, and local settings files neither run nor appear in the list, so their absence isn't a syntax problem.

**The menu shows no hooks and no such notice.** Examine the settings file. It must be valid JSON, which rules out trailing commas and comments. It must also be in the right place: `.claude/settings.json` for project hooks, `~/.claude/settings.json` for global hooks.

**The message includes `blocking because Git Bash wasn't found`.** This one is specific to Windows. Claude Code didn't find Git Bash, and the hook, which failed or timed out, blocked the tool call.

**The message is "jq: command not found".** Either install `jq` or rewrite the JSON parsing in Python or Node.js.

**The script doesn't run at all.** Mark it executable with `chmod +x ./my-hook.sh`.

**The notice mentions JSON.** Read which kind, since both can follow an exit code of 0:

| Notice | What stdout was | Response |
|---|---|---|
| JSON validation message | parseable JSON that failed schema validation | compare the payload with the hook output format |
| JSON parse message | object-like text that wasn't valid JSON | build the payload with an encoder such as `jq`, so quotes and backslashes in values are escaped |